**Making a dependency checklist for our per-session sandboxes. Which tools go on the host, and which in the image?**

The example spawn-script setup for self-hosted Claude Managed Agents sandboxes (beta) has a short list for each side.

- **Poller host:** `jq`. The spawn script, which `ant beta:worker poll --on-work` calls for each claimed work item, runs on the host and uses `jq` to read the work item's secret from JSON on standard input.
- **Sandbox base image:** `/bin/bash` is required.
- **Image build:** `curl` is used for one thing, downloading the `ant` CLI.

The line that needs `jq` is this one:

```bash
ANTHROPIC_WORK_SECRET="$(jq -r '.secret // empty')"
```

Because it executes before the sandbox launches, a copy of `jq` inside the image doesn't satisfy the requirement.